**Q: There's a string in our logs, `vlt_011CZkZDLs7fYzm1hXNPeRjv`. What kind of thing is that? A teammate thought vault IDs would start with `vault_`.**

That string has the form of a vault ID, and your teammate has the prefix wrong. In the Claude API's Managed Agents beta, a vault stores credentials for agents to use during sessions, and its unique `id` begins with `vlt_`. The full word does show up elsewhere in the same object: the `type` field of a `BetaManagedAgentsVault` is `"vault"`, which may be where the mix-up came from. You receive the `id` in the response when you create a vault with `POST /v1/vaults`. It is separate from `display_name`, the human-readable name you choose.